# Troubleshooting Claude Team plan invoices

**Problem: An old invoice or receipt can't be found.**
Every Team plan invoice is emailed automatically to the organization's billing email address or addresses. Anyone who receives those messages can search their mailbox for the subject line "Your receipt from Anthropic" to bring up earlier invoices. An organization owner can also get a copy directly: in the Invoices section, click the "View" button next to the invoice, then click "Download invoice" in the Stripe tab that opens.

**Problem: Invoices go to the wrong person, or a second person needs them.**
Contact Anthropic's Support team and ask to change the billing email address or to add more addresses. The change needs authorization from an organization Owner. When the request adds recipients, copy the account Owner on it. Once approved, the change covers all future invoices.

**Problem: Invoices include tax, but the organization is tax-exempt.**
It isn't currently possible to create a tax-exempt Team plan account while signing up, so the exemption is handled afterward:

1. Subscribe to the Team plan.
2. Click the message icon in the bottom right of the Claude Help Center to reach the Support team.
3. Share the organization's tax-free verification document.

Anthropic's Billing team then reviews the document. After that review, Anthropic can manually mark the billing account as exempt and issue a credit note that refunds any tax charges.